**Q: A teammate told me some of our compile errors come from bugs in Zoom's own Windows Meeting SDK headers, not from our code. Is that plausible?**

Yes, that matches what the `zoom-meeting-sdk-windows` skill reports. The skill, part of the partner-built Zoom plugin in Anthropic's knowledge-work-plugins repository, names three dependency bugs in the Zoom Meeting SDK for Windows headers. The first is that `#include <cstdint>` is missing from the SDK headers. The second is that `meeting_participants_ctrl_interface.h` doesn't include `meeting_audio_interface.h`. The third is that `rawdata_renderer_interface.h` only forward-declares `YUVRawDataI420`. The skill's Build Errors Guide (`troubleshooting/build-errors.md`) provides the fixes, and its documents are based on SDK v6.7.2.26830.